**Placeholders only get me so far. Is there a real, completed MCP charter I can look at?**

There are two, one for each type of Model Context Protocol (MCP) group. The Transports charter is a filled-in example for a working group, and the Security charter is a filled-in example for an interest group.

Choose the one that matches your group, since the template treats the two types differently: sections marked **(WG only)** are required for working groups and optional for interest groups. Use the example as a reference, and build your own charter by copying `.github/CHARTER_TEMPLATE.mdx` from the `modelcontextprotocol/modelcontextprotocol` repository and replacing its placeholders.